**Producing office files that follow a template**

A team may need a slide deck in its usual template, or a workbook with several sheets and formulas that go beyond the trivial. Claude Opus 5 fits both needs: its decks are well structured, and it can both create and work with complex spreadsheets. The developer's part is to supply the formatting requirements. Any particular template or style belongs in the Claude Opus 5 prompt.